`/bug` and `/feedback` are commands you type into the prompt box of the Claude Code VS Code extension to open the problem report. Either one accepts an optional description, and any text you add becomes the starting content of the report. For example:

```
/bug The chat panel stays blank after reloading the window
```

Both commands require Claude Code v2.1.229 or later. They show a notice in place of the report when feedback has been turned off.